**Q: Any Y Combinator companies actually built with Claude Code? Names, please.**

Three appear in a founder story titled "How three YC startups built their companies with Claude Code," which Anthropic lists among the resources in *The Founder's Playbook: Building an AI-Native Startup*. They are HumanLayer (F24), Ambral (W25) and Vulcan Technologies (S25), with the codes in parentheses marking each company's Y Combinator (YC) batch. As the playbook summarizes it, the story examines how these startups used Claude for two things: getting prototypes to market fast, and scaling AI-powered platforms with agentic coding workflows, in which a coding agent carries out development work.